**Q: I've been comparing models for a few weeks and have the Claude Haiku 4.5 specs and prices already. What I can't find is how Anthropic tested it for safety. Is that written up anywhere?**

Yes, the document you want is the Claude Haiku 4.5 system card. Anthropic publishes it for this model, and it covers two subjects: the safety evaluations of Haiku 4.5 and the decisions made about deploying it. It's hosted on Anthropic's main website:

https://www.anthropic.com/claude-haiku-4-5-system-card

Searching for "system prompt" leads somewhere else, to the prompt that Haiku 4.5 uses on claude.ai and the Claude apps, which appears in the Claude Platform release notes. For safety testing and deployment decisions, "system card" is the term to look for.